**Migration note: moving a Claude Managed Agents deployment to a self-hosted sandbox**

Our release-notes agent has been running in a cloud environment, where it called an internal deploy API from `bash`. The API key lived in a vault (Anthropic's credential store) as an `environment_variable` credential. In that arrangement the sandbox holds only an opaque placeholder, and Anthropic replaces it with the real key at egress, solely on requests to the hosts the credential allows.

That mechanism does not carry over, because `environment_variable` credentials are not yet supported on self-hosted sandboxes. The replacement is a custom tool, meaning a tool whose calls our own application executes:

1. The agent emits an `agent.custom_tool_use` event.
2. Our orchestrator reads the event's `evaluated_permission` and proceeds only if the call is allowed.
3. The orchestrator, which already holds the deploy key, makes the API call.
4. It replies with `user.custom_tool_result` on the same authenticated event stream.

We expose no public endpoint this way, and the sandbox never sees the key.

Two shortcuts came up in planning and were rejected. One was writing the key into the system prompt or the first user message; anything placed there persists in the session's event history. The other was staying on the cloud environment and vaulting a Slack incoming-webhook URL for notifications. Vault substitution reaches request headers and body only and never the URL path, so an endpoint whose secret sits in its path cannot be vaulted. Where vault substitution is available, Slack should be called with header-based auth: a bot token in the `Authorization` header via `chat.postMessage`.